Two models decline in turn and a third one answers: the Claude API response under the server-side fallback beta records each step. Its `content` holds two `fallback` blocks, one for each decliner. The iterations list, `usage.iterations`, has a `message` entry for both decliners and then `fallback_message`. Entries can't always be counted as attempts, because any attempt that runs server tools produces several. Had the third model declined as well, the response would carry a `fallback` block per handover and iterations of the same shape, and it would end with `stop_reason` set to `refusal`.